"Where does the token file go?" asks an engineer wiring a customer-feedback agent to Linear's hosted MCP server (`mcp.linear.app`). His plan is a startup script that drops the token into the agent's working directory so that tool calls can pick it up.

Claude Managed Agents needs no such file. He stores the token as an MCP credential in a vault, Anthropic's managed credential store, keyed by `mcp_server_url`, and passes the vault in `vault_ids` when creating the session. Each MCP tool call then travels through an Anthropic-side proxy, which fetches the credential from the vault and attaches it to the outbound request. The token is never placed in the sandbox where the agent's code runs.

Vault credentials are the only way to authenticate MCP servers. Hosted servers like this one typically require OAuth bearer tokens, not the service's native API keys.